An engineering manager, Tomasz, is deciding whether to recommend an add-on to his five developers. Their LLM (large language model) application relies on Langfuse, the open-source LLM engineering platform, and he wants a plain list of what the add-on covers before anyone installs it.

The Langfuse plugin for Claude Code gives skills for five kinds of task:

1. Setting up tracing and observability in LLM applications.
2. Migrating hardcoded prompts into Langfuse's managed prompt system.
3. Querying traces and datasets via the Langfuse CLI, its command-line tool.
4. Configuring CI/CD experiment gates for automated regression checks.
5. Looking up Langfuse documentation, SDK usage and integration guides.

Tomasz can compare these five with his team's backlog. A developer starts any of them by asking Claude in natural language.